**Q: Once I've converted a raw Zoom Video SDK frame to RGB, how do I get it onto my Windows window?**

The Zoom plugin's Windows Video SDK skill draws it with GDI. It describes the frame in a `BITMAPINFO` with `biHeight = -height` (negative for a top-down image), `biPlanes = 1`, `biBitCount = 24` and `biCompression = BI_RGB`. Between `GetDC` and `ReleaseDC`, it calls `StretchDIBits` with `DIB_RGB_COLORS` and `SRCCOPY`, scaling the frame to the client rect of your window, `hwnd`.

```cpp
HDC hdc = GetDC(hwnd);

BITMAPINFO bmi = {};
bmi.bmiHeader.biSize = sizeof(BITMAPINFOHEADER);
bmi.bmiHeader.biWidth = width;
bmi.bmiHeader.biHeight = -height;
bmi.bmiHeader.biPlanes = 1;
bmi.bmiHeader.biBitCount = 24;
bmi.bmiHeader.biCompression = BI_RGB;

RECT rect;
GetClientRect(hwnd, &rect);

StretchDIBits(hdc,
    0, 0, rect.right, rect.bottom,
    0, 0, width, height,
    rgbBuffer, &bmi,
    DIB_RGB_COLORS, SRCCOPY);

ReleaseDC(hwnd, hdc);
```

The skill warns that manual rendering may show tearing or artifacts.